An operations analyst at a utility runs Claude Code unattended with `claude -p`, and an extension in the session's dev-mods folder never loads. There was no prompt for anyone to click.

The utility enabled `forceHotReloadPrompt`, an option of Claude Code's built-in `sec-default` plugin that asks a person before mods in that folder load. When nobody can answer, the mod is refused and nothing is kept. That covers `claude -p`, a session not yet bound, and a question that was rejected or dismissed. The same happens when the plugin's hook fails, through its `.catch`. The refusal reads:

```
nobody answered the question about it (forceHotReloadPrompt); <plugin> was not loaded
```

A start's first load can come before a session is bound. The engine judges such a plugin again once one is, and then the person is asked.